New students at a law school clinic might otherwise skim a PDF on their first day. The legal-clinic plugin in the anthropics/claude-for-legal repository aims to replace that with guided onboarding through its `/ramp` command, which students run at the start of each semester. What `/ramp` teaches covers how the clinic's procedures work, its conventions for managing cases, what is expected of students, and ethical reminders. All of that material comes from the clinic handbook or procedures doc, which the professor provides during the `cold-start-interview` setup.